**Q: Beyond correct figures, what does datapack-builder expect a finished data pack to look like?**

Two review steps in the datapack-builder skill, part of Anthropic's investment-banking plugin, cover this. The structure and completeness check confirms that all required tabs are present in the proper sequence, that the executive summary fits on one page, that the workbook flows logically from summary to detail, and that no data is missing. The professional presentation check looks at appearance. Borders stay minimal and are used only for structure, sub-items are indented by 2 spaces, single and double accounting underlines are applied properly, and column widths are neither too narrow nor too wide.